A hotel chain runs Claude Enterprise, and its internal portal shows each staff group, the people in it and the permissions it holds. After an SDK upgrade, group cards show no roles and role labels come up blank, with no error logged.

The portal reads role-based access control (RBAC) data through `client.beta.organization.rbac_groups` and `.rbac_roles`, using a scoped key that the primary owner creates in claude.ai. API version `2026-10-21`, which newer SDK and CLI releases send by default, dropped three old response fields:

| Endpoints | Old | New |
| --- | --- | --- |
| RBAC groups: create, list, retrieve, update | `roles` | `role_ids` |
| RBAC group members: list, add, remove | `group_id` | `rbac_group_id` |
| RBAC roles: list, retrieve | `name` | `display_name` |

Changing the portal to read the new names fills the cards and labels again.